**From a tested SSH connection to a running Claude Code session**

Starting remote work in Claude Desktop ends with typing your task and pressing **Enter**, and a few steps lead up to that. Claude Code needs a project folder on the remote machine, picked in the **Select remote folder** dialog or through **Choose folder** next to the environment selector. A `Trust this workspace?` question may come up, and **Trust workspace** is the answer only for a folder whose contents you trust. Before all of this, the tested connection is saved with the **Add SSH connection** button.